**Troubleshooting: the MCP Apps skill or the generated app**

These entries cover building an MCP App (an interactive UI application for the Model Context Protocol) with an AI coding agent and the `create-mcp-app` skill.

**It is unclear whether the agent has the skill.** Put the question to the agent: "What skills do you have access to?" A working installation shows `create-mcp-app` among the available skills.

**The skill was installed manually but is not listed.** Manual installation has two parts. The first is the clone:

```bash
git clone https://github.com/modelcontextprotocol/ext-apps.git
```

The second is copying `ext-apps/plugins/mcp-apps/skills/create-mcp-app` into the agent's skills directory. Check that the copy was done and that it went to the directory for the agent in use:

| Agent | macOS/Linux | Windows |
| - | - | - |
| Claude Code | `~/.claude/skills/` | `%USERPROFILE%\.claude\skills\` |
| VS Code, GitHub Copilot | `~/.copilot/skills/` | `%USERPROFILE%\.copilot\skills\` |
| Gemini CLI | `~/.gemini/skills/` | `%USERPROFILE%\.gemini\skills\` |
| Cline | `~/.cline/skills/` | `%USERPROFILE%\.cline\skills\` |
| Goose | `~/.config/goose/skills/` | `%USERPROFILE%\.config\goose\skills\` |
| Codex | `~/.codex/skills/` | `%USERPROFILE%\.codex\skills\` |
| Cursor | `~/.cursor/skills/` | `%USERPROFILE%\.cursor\skills\` |

**The agent is missing from the table.** The list is not comprehensive. Other agents may support skills in different locations, so consult that agent's own documentation.

**The scaffolded app does not start.** Check the current directory, because you might need to be in the app folder before running anything. Then use the command line that matches the shell: `npm install && npm run build && npm run serve` on macOS/Linux, or `npm install; npm run build; npm run serve` in Windows PowerShell.